Halfway through an Okta form, a systems administrator at a freight brokerage is staring at empty fields that ask for a sign-on address and an audience identifier, unsure where those values live. When configuring Okta single sign-on (SSO) for Claude, the ACS URL (Okta's Single sign-on URL), the Entity ID (Okta's Audience URI), and the credentials for SCIM automatic provisioning all come from the WorkOS setup flow inside Claude's Identity and access settings.

The location depends on the kind of organization:

- Team and Enterprise plans: claude.ai/admin-settings/identity
- Console organizations: platform.claude.com/settings/identity

She starts the SSO setup flow at the address for her Enterprise plan and keeps it open beside the Okta Admin console, copying values across as each step calls for them. SCIM itself is limited to Enterprise plans and eligible Console organizations.